**Finding call journey and engagement logs in Zoom Contact Center**

Historical data on a call's journey from Zoom Phone to Contact Center is available through `GET /contact_center/analytics/log/historical/journey`, whose operation ID is `ListhistoricalZoomphonetozcccalljourneydata`. When the goal is historical engagement log data instead, the request is `GET /contact_center/analytics/log/historical/engagement`, known by the operation ID `Listhistoricalengagementlogs`. Both paths share the prefix `/contact_center/analytics/log/historical/`. The Zoom Contact Center API reference of the partner-built Zoom plugin (anthropics/knowledge-work-plugins) places them under Reports V2 (CX Analytics).